**How a rollup request is routed in the TRES Finance plugin**

Asking Claude Code to "show my rollup rules" produces a list of existing TRES Finance rules and nothing more, while "delete a rollup rule" leads to a dedicated deletion procedure. A request to suggest, create or propose rules starts something larger: a pipeline numbered Steps 0–6 in which candidates are drawn from the data, checked against real transactions, presented and then created. This routing, and the data-driven discovery flow at its center, is defined by the tres-rollup-rules skill.